Billing, credit balance and live conversion rates are three things that users can track through an identity and fraud plugin in the Claude marketplace, its listing says. The same description covers investigations, which can run across cases, blocklists and review queues. These capabilities are attributed to a Model Context Protocol (MCP) server named the Didit MCP server.